For months a climate modeler has pasted terminal output from his department's Linux server into a chat, then typed Claude's suggestions back by hand. Claude Science can work on that server itself through an SSH connection, which needs Claude desktop app version 18.57950 or later.

1. In the desktop app, go to **Science** in the sidebar.
2. Under **Remote compute**, select **Add compute**, then **Connect over SSH instead** if it appears.
3. Pick the machine, or select **Add SSH connection** to add it.
4. Select **Connect**, or select **Start new chat** and send the message.
5. Select **Allow** when Claude asks.

After that, Claude can use the server in his other chats in the app too. The same steps work for Apple silicon Macs. Over SSH, Claude runs shell commands as him with no sandbox, so it can change and delete files on the server.